"The browser couldn't be verified" is roughly what Lucia, a financial analyst, reads each time she tries to approve a sign-in for Claude Desktop on third-party (3P). Restarting the browser changes nothing.

A blocked host can cause this. The claude.ai and Claude Console sign-in and approval pages run a browser check from `hcaptcha.com` and `*.hcaptcha.com`. On claude.ai, the check also needs `captcha.claudeusercontent.com`. If a host that the check needs is blocked, signing in or approving can fail with a message that the browser couldn't be verified. Cloudflare can also check the browser, from `challenges.cloudflare.com`, before a page loads.

Lucia's administrator should allow these hosts on the perimeter firewall. They matter for **Sign in with Claude Console** and for Import from claude.ai, and the app's **Egress** list can leave them out.